Nervous about breaking things, a developer at a museum network added a special branch to her backup-and-restore tool: skip any Slack channel whose Claude sessions run on machines reserved for the conservation lab.

She can back those channels up normally. The lab's machines are a restricted pool, a self-hosted runner pool that only some members may use, and the Claude Tag API (beta header `experimental-claude-tag-2026-10-21`, Claude Enterprise only) reads a channel or workspace on such a pool like any other. The response carries the pool's `ccpool_` ID in `environment_id`. Sending that same ID back to the level that stores it makes no change to the environment.

The restore must target the level that stores the ID. Using a saved ID to put a level on the restricted pool returns `400` with `runner_pool_restricted`, and so does changing or clearing the environment of a level already there.